**Is an answer from a fallback model discarded by the thread helper the same way a refusal is?**

No. The Claude SDK helper for message threads (beta) drops a refused turn, but it keeps a response that a fallback model wrote. It spots one by the `fallback_message` entry in `usage.iterations`. Server-side fallback works with threads on the Claude API.

A thread keeps one model, so the API doesn't store that turn and you can't continue from its `id`. The helper therefore makes its next turn a new create request with the full conversation, fallback response included, and it doesn't wait for a 404 error first. That request still uses the `model` and `fallbacks` you set; the helper doesn't switch to the model that answered.